**`/resume` and `claude --resume` on background sessions**

`/resume` and `claude --resume` were improved in Claude Code 2.1.285 (September 29, 2026) for sessions running in the background. Where they had previously refused, they now opened the running session. A prompt supplied on the command line was sent to that session as its next turn:

```
claude --resume <id> "prompt"
```